Priya is writing a cleanup tool in Go that looks at one old revision of a skill on the Claude API and then removes it. She copied her call from the code that lists revisions, where the skill ID follows the context. The tool compiles, because both values are strings, but she has put the wrong value in that position.

In the Anthropic Go SDK (anthropic-sdk-go), `client.Skills.Versions.Get` and `client.Skills.Versions.Delete` take the version as their positional string argument, not the skill ID. Both address /v1/skills/{skill_id}/versions/{version}, the first with GET and the second with DELETE.

```go
// getParams is an anthropic.SkillVersionGetParams.
// deleteParams is an anthropic.SkillVersionDeleteParams.
found, err := client.Skills.Versions.Get(ctx, version, getParams)
if err != nil {
	return err
}
deleted, err := client.Skills.Versions.Delete(ctx, version, deleteParams)
```

Here `found` is a `*anthropic.SkillVersion`, and `deleted` is a `*anthropic.DeletedSkillVersion`.